Building a retrieval-augmented generation system on Thomson Reuters content is off limits to users of the company's CoCounsel Legal connector in Claude. So is turning that content into a knowledge base, index, embeddings store, or retrieval or inference source for any AI system, or using it to train, fine-tune, or improve any AI or machine-learning model. Acting indirectly through a tool, agent, model, or interface, a model context protocol (MCP) connection included, is treated the same as acting directly. These limits are written into the connector's Usage Terms on its marketplace listing.